The Zoom MCP (Model Context Protocol) endpoint model is shared by instance/cluster, according to the "APIs vs MCP Routing" guide in the partner-built Zoom plugin for Claude. The guide lists this among its MCP client and transport constraints and attaches a warning to it: "do not assume per-customer dedicated endpoint generation."